The browser carries the one-time code, and the back end redeems it. That is the division of work when a customer links their Claude organization to a product so that it can pay for Claude usage. The exchange request to `auth.claude.com` comes from the product's back end, which gets the connection ID and OAuth tokens in return. In OAuth vocabulary, this Linked billing handshake in Claude Platform OAuth (beta) is the authorization code flow with PKCE.